Kwame builds an uptime dashboard in Python, and each of his background fetchers writes successes and failures straight into lists on the object. He wants a cleaner way for a worker to report that a request failed.

The fixed `WebScraper` that Claude Sonnet 4.6 (`claude-sonnet-4-6`) writes in the Claude Cookbook memory tool tutorial (May 22, 2025) gives him a pattern. Its worker method, `fetch_url()`, returns a dict and does not modify shared state. Success yields `url`, `status` and `content_length`, while a caught `requests.exceptions.RequestException` yields `url` and `error`.

```python
def fetch_url(self, url: str) -> Dict[str, Any]:
    try:
        response = requests.get(url, timeout=5)
        response.raise_for_status()
        return {
            "url": url,
            "status": response.status_code,
            "content_length": len(response.content),
        }
    except requests.exceptions.RequestException as e:
        return {"url": url, "error": str(e)}
```

The coordinating method, `scrape_urls()`, then sorts each returned dict in the main thread by checking `"error" in result`. Failed URLs go to one list, and successful results go to another.